**Q: Help! I use Claude Code with Amazon Bedrock through my company's AWS SSO, and new browser login tabs pop up again and again while I work. How do I make it stop?**

Two changes should end it. First, open your Claude Code settings file and delete the `awsAuthRefresh` setting, because Claude Code re-runs it when credentials are still expired and each run opens another tab. Second, sign in to AWS yourself in the shell before you launch Claude Code:

```bash
aws sso login --profile=your-profile-name
claude
```

Substitute the name of your own AWS profile for `your-profile-name`. This authentication loop can show up when a corporate VPN or a TLS inspection proxy interrupts the SSO browser flow.